**CircleCI connector: debugging broken builds**

The CircleCI connector on the Claude marketplace gives Claude two ways to investigate when something breaks in a CI/CD pipeline. Claude can pull the failure logs for a specific build and help the user understand what went wrong. It can also dig into the test results for a job to pinpoint which tests failed and why. The data comes through the CircleCI MCP Server, a remote server hosted by CircleCI.